**The `503` refusal and its two marks**

A `503` refusal, in a Linked billing token refresh (Claude Platform OAuth, a Beta Service), is a `503` from `auth.claude.com` that has two marks together: a `retry-after` header and `"type": "error"` at the top level of the body. It revoked nothing. Wait at least as long as `retry-after` says, then send the refresh token again; a `429` is handled the same way, with backoff when it has no such header. A `503` missing either mark isn't a refusal and counts as any other `5xx`.